**If a failure could be dangerous, the safety warning comes before the list of causes, correct?**

Correct. In the breakdown-to-next-report skill of the Claude for Manufacturing plugin, safety outranks the normal sequence of steps. Where a machine failure has a safety implication, that implication is surfaced first, ahead of any diagnosis. The skill's instruction is direct: "Never let a diagnosis suggestion precede a safety flag." Its quick start places the same rule right after capturing the event, under the words "SAFETY FIRST," and before any evidence is read or causes are ranked.